**Matching strings in a config file to Opus and Fable versions**

A `model` value found in a project that calls Claude Models on Google Cloud (Anthropic managed) decodes by reading the last hyphen as a decimal point when two numbers appear. Thus `claude-fable-5-2` and `claude-fable-5-1` are Claude Fable 5.2 and 5.1, and `claude-fable-5` is Claude Fable 5. Likewise `claude-opus-5-6`, `claude-opus-5-5`, `claude-opus-4-8`, `claude-opus-4-7` and `claude-opus-4-6` are Claude Opus 5.6, 5.5, 4.8, 4.7 and 4.6, while `claude-opus-5` is Claude Opus 5.